PowerPoint, PDF, and HTML are the export formats for a slide deck, while HTML, PDF, and PNG are the formats for a design, so PDF and HTML are common to both. Sharing either kind of work with other users inside Claude is not possible. These limits and formats apply to Anthropic's November 19, 2026 beta of Design and Slides on Claude Desktop with a third-party provider.